Do the internal MCP servers of a Claude Enterprise MCP tunnel have to be excluded from a forward proxy? They don't: only connections to Anthropic pass through it, so there is no need for `NO_PROXY`. You also must not set `HTTP_PROXY`. What the setup component and the tunnel client do need is the forward proxy's address, written with an `http://` prefix and supplied in the `HTTPS_PROXY` environment variable.